When the audience for a Claude legal summary is not made up of legal experts, confusing jargon does not belong in it, and for any audience the wording should be clear and simple to follow. That expectation is the success criterion called readability. A summary should also portray legal arguments and positions evenhandedly, without slant, which is assessed under the criterion of bias and fairness.